The Public Holdings connector, which brings a Public investment portfolio into Claude, has a group of tools for instruments and market data. That group includes `get_all_instruments`, `get_instrument`, `get_quotes`, `get_price_history` and `get_bond_details`. Market data is also one of the subjects in the connector's tagline, "View your Public portfolio, market data and preflight trades."